Version v9, build 20260317 or later: that is the minimum for the Denodo MCP Server when Claude Desktop is to query Denodo Virtual DataPort databases through it. Meeting the version is not enough on its own, because the server must also be up and reachable. These requirements come from the Claude marketplace listing for the extension that makes the link, the Denodo MCP Connector.